**The `text` field of `ComputerLeftClickDragInput`**

`ComputerLeftClickDragInput`, the input for the `left_click_drag` action of the Claude Messages API's `computer` toolset, includes a field named `text`. It is an optional string that may also be null, and it gives a key combination to hold down during the drag. Example values are "ctrl", "shift" and "ctrl+shift". This input drags from one point to another with shift held:

```json
{ "start_coordinate": [120, 80], "coordinate": [300, 240], "text": "shift" }
```